**Q: We inherited a repo, and a lot of it was written by people who left long ago. I assumed the full scan in the Claude Security plugin would only look at code I wrote myself. Is that so?**

No. The Scan Codebase option of the Claude Security plugin for Claude Code, which is in beta, covers the whole repository, including code you didn't write, so the inherited parts are in scope. It works in four stages. First it maps the repository's architecture. It then builds a threat model for every component. Next it fans research agents out across the code to look for vulnerabilities. Finally, it verifies what those agents find.